League night is approaching, and the scoring app of a bowling association can't be reached from Claude. The developer hand-edited several config files last week and suspects that two of them disagree.

In a Claude Enterprise MCP tunnel, two errors in the proxy's log point to such a mismatch:

- **`no route for host`** on Docker Compose: every name under `servers` in `config/tunnel-client.yaml` needs a route in `config/mcp-proxy.yaml`. Add the missing routes.
- **`refused inner TLS handshake`**: compare `tunnel_domain` in the log line with the tunnel's page, which an Owner opens from **Organization settings > Tunnels** in claude.ai. If the values differ, correct the wrong tunnel domain or ID.

Both files are in the install's deployment directory. After editing a setting, apply the change to the install.